**Q:** Could my `deploy` tool just take an `approved: true` input that Claude fills in after it sees the sign-off? I'm using async tools on the Claude Messages API, where the approval result arrives late.

**A:** Drop that input. Async tools let Claude continue while a call marked `status: "running"` is pending, so `deploy` can be called early or on the strength of fake text. Refuse the call until your own records show that the approval or check passed. Fill those records from the approver or the checking system itself, never from anything Claude sends or from text that a tool passes on. In Python, where `approvals` is your own store and only the approval system writes to it:

```python
def deploy(release_id):
    if not approvals.get(release_id):
        return "Refused: no approval on record."
    return start_deploy(release_id)
```